**`--model` and `/model` with Mantle**

The `--model` flag and the `/model` command both select a Mantle model in Claude Code. Mantle is the Amazon Bedrock endpoint that serves Claude models through the native Anthropic API shape, and its IDs start with `anthropic.` and omit the version suffix. The flag is passed on the command line:

```bash
claude --model anthropic.claude-haiku-4-5
```

`/model` is run inside Claude Code. The models available depend on what the organization has been granted.